Rosa runs a bike repair shop and spends every Sunday night guessing which tubes and brake pads to buy. She wants the guess replaced by numbers, but she does not want anything purchased behind her back.

The inventory-planner skill in Anthropic's Small Business plugin, published in the anthropics/knowledge-work-plugins GitHub repository, works out what to reorder and when from actual sales. For each item it computes 7-day and 28-day sales velocity (units sold per day), projects a conservative stockout date, sizes a 60-day reorder quantity, and drafts the purchase orders and vendor emails to cover it. Nothing is ordered and no vendor is emailed without her approval.

In Claude Code she installs the plugin with:

```bash
claude plugin marketplace add anthropics/knowledge-work-plugins
claude plugin install small-business@knowledge-work-plugins
```

In Cowork, it installs from claude.com/plugins.